Researchers at a university use a grant finder that looks up open funding calls online and fills a table with funder, deadline and topic. Its developer works in TypeScript and wants one dependable way to get that row out of Claude's reply.

Two Claude API features combine here: JSON outputs (`output_config.format`), which hold the response to a schema, and server tools, in this case web search. The reliable pattern, in TypeScript and Python alike, is:

1. Send the request with `client.messages.create()`, not with a parse helper such as `client.messages.parse()`.
2. Check the stop reason, since a refusal or the token limit can end the response early.
3. Find the last block whose type is `text` and parse the JSON from it.

The parse helpers read the first `text` block, which can hold text or JSON that Claude wrote around the search. With web search, the JSON carries no citations.